**A teammate archived our agent's memory store by accident. Is the data gone, and can we reverse it?**

You can't reverse it, but you can still read the data. In Claude Managed Agents (beta), `POST /v1/memory_stores/{memory_store_id}/archive` (ArchiveMemoryStore) is one-way, and no unarchive operation exists.

Here is what changed. The archived store, a workspace-scoped memory that persists across sessions, can no longer be attached to new sessions, and nothing can be written to it. API reads still work, as do deletes and redaction (clearing the content of a memory version). So a call such as `GET /v1/memory_stores/{memory_store_id}/memories/{memory_id}` still returns a memory from that store. For new sessions that need writable memory, create a fresh store with `POST /v1/memory_stores`.